**Anthropic Ruby SDK 1.1.0 (2025-05-22)**

Version 1.1.0 of the Anthropic Ruby SDK was released on 2025-05-22, one day after 0.1.0-beta.9. Its API update added the Claude 4 models, the Files API, the code execution tool and the MCP (Model Context Protocol) connector, among other features. The Files API was later reported as generally available in version 1.64.0 (2026-08-19).